**Surely every row a tool returns ends up in the model's context and costs tokens anyway? I don't see how calling tools from code on the Claude API could be cheaper.**

That assumption doesn't hold for programmatic tool calling, the feature where Claude calls your tools from a script in a code execution container. Your result is passed back to the running code, which works through the large result set before anything returns to Claude. In a batch job the script can total, rank or filter the rows, so only the aggregated conclusion comes back in place of the raw data. A script that sums revenue across five regions, for example, can print a single line naming the best one.

The feature needs the code execution tool at version `code_execution_20260120` or later and a supported model, such as Claude Opus 5.6.